A `webhook-id`, the identifier of one delivered webhook message in the Model Context Protocol (MCP) Events extension (SEP-3415, created 2026-10-05), is generated by the server. It is therefore always header-safe and contains no `.`, so it cannot make the signed string of a delivery ambiguous. An `eventId`, which identifies the upstream event and may be controlled by the upstream system, could cause that ambiguity. Off-the-shelf webhook infrastructure such as Svix also generates `webhook-id` itself, so the separation matches what such senders do.